Halfway through a Claude Code session running in the cloud, Amara decides the test sweep she just ran should repeat every night. She types the slash command she normally uses on her own machine, and Claude Code says it isn't available in that environment.

The command is `/schedule`, which manages cloud scheduled tasks: saved prompts, repositories and connectors that run automatically (research preview). It doesn't work inside a cloud session.

Amara can use the web interface at `claude.ai/code/routines` to create and manage the task. The same route works when the CLI sign-in is what blocks `/schedule`, for example when the terminal uses a Console API key. Two conditions apply on the web: she needs a Pro, Max, Ultra, Team or Enterprise account there, and her organization's settings and roles must allow scheduled tasks.